**Q: Plugin lives in `tools/formatter` of a different repo than my Claude Code marketplace. How do I reference just that folder?**

Use a `git-subdir` plugin source in `marketplace.json`. Its `path` field names the subdirectory that contains the plugin, and Claude Code installs only that subdirectory:

```json
{
  "name": "formatter",
  "source": {
    "source": "git-subdir",
    "url": "https://github.com/your-org/monorepo.git",
    "path": "tools/formatter"
  }
}
```

The `url` field accepts either a full git URL or GitHub `owner/repo` shorthand, so `your-org/monorepo` is valid here as well. You can add `ref` for a branch or tag and `sha` for a commit. For a plugin in a subdirectory of the marketplace repository itself, use a relative path such as `./plugins/formatter` instead.